**Q: QA ran our trimmed transcripts through Claude Sonnet 5.5 with no errors and nothing dropped. Can I close the preserved-thinking ticket?**

Not on that evidence. The preserved-thinking check compares each `thinking` block's `signature` with the conversation sent before it. When the enforcement field (`drop_block` or `error`) is unset, a request with edited history can come back with no dropped blocks and no 400. To get a real verdict, replay those transcripts with the field set on the test requests. Some models behave differently because the check is enforced by default: the 5.6 models, Claude Fable 5.2, Claude Mythos 5.2, and Claude Mythos 5.1 on the Claude API, Vertex and Foundry. There, a request sent with the preserved-thinking header alone still gets the 400.